**Accept edits mode: publishing a new artifact from a scheduled task**

Accept edits mode has its own artifact rules for Claude Code cloud scheduled tasks (formerly routines, in research preview). When the task's schedule or **Run now** starts the run, Claude can publish a new artifact without asking, and that artifact starts private. Runtime capabilities are the exception. If the publish declares them for the page, such as connector calls or file downloads, Claude either asks first or can't add those capabilities. These rules don't apply to runs in auto mode.